High replaced medium as the default effort level in Claude Code 2.1.94, released April 7, 2026, for a named set of users: those with an API key, those on Bedrock, Vertex or Foundry, and those on Team or Enterprise. A user in one of these groups who preferred another level could control it with the `/effort` command.